A team planning how long it can build on a model needs the earliest retirement date. For the model that Anthropic released on November 9, 2026, retirement comes no sooner than November 9, 2027, one year later. That model is Claude Fable 5.2 (`claude-fable-5-2` on the Claude API), whose status is listed as Active (latest).